Writing your own retry is the third way to recover from a Claude API refusal, alongside server-side and client-side fallback, which are both in beta. It fits apps whose handling of a declined request needs custom logic. The developer writes the code that resends the request to another model. To avoid paying for a second cache write on that retry, the developer also redeems fallback credit.